When a system turns out not to be connected during meeting prep, someone has to offer the advisor the manual fallback, and only the main agent is talking to the advisor. For that reason the pre-meeting skill in Anthropic's Claude for Financial Advisors plugin gives the offer to Claude in the main conversation and not to the `source-extract` subagent that was dispatched to read the system. The subagent reports `NOT CONNECTED`, and the skill handles that case under what it calls the Connector Placeholder Convention.